**Q: With Enterprise Frontier Safeguards on Claude Platform on AWS, how do I find out who is touching my bucket and my encryption key?**

Check your own logs. For Enterprise Frontier Safeguards (EFS, in beta), AWS CloudTrail is where you see who reaches both your Amazon S3 bucket and your customer-managed key, the optional AWS KMS key that you create and register with Anthropic.

For the bucket, review the `AssumeRole` calls into the IAM roles your setup created, and confirm they come from the Anthropic AWS account named in your setup file. For the key, review the `Encrypt` or `Decrypt` calls and confirm that those from outside your team show the service principal your key policy allows. Should any other caller turn up, contact your Anthropic account team.